A tester named Tomasz watched a colleague at another company demo the spreadsheet analyst from the assistant-ui Managed Agents quickstart in anthropics/claude-quickstarts, and the replies there flowed in bit by bit. On his own team's copy, each reply appears all at once. He wonders whether to file a bug.

The likely explanation is the streaming gate. Token previews, which the app requests with `event_deltas` when it opens a session's event stream, are part of the 2026-07-01 Claude Managed Agents update and are gated per organization. They are also best-effort and never persisted. An organization without the gate runs the same code path in the quickstart: everything still works, and replies arrive whole instead of streaming. Tomasz needs no change to the app's code for it to function.